`profiles.<name>.outside_routes` is a profile setting in the `openshell-policy/` demo of anthropics/claude-quickstarts. The dispatcher refuses a session whose agent has web tools, MCP servers or sub-agents, logging `this session's agent reaches the network outside its sandbox: ...`, because the ceiling (the signed limit on sandbox policy) does not govern those routes. The fix is to turn them off on the agent or, if the user accepts that gap, to set `profiles.<name>.outside_routes: true`. A related setting, `profiles.<name>.agents`, makes the dispatcher refuse any agent it does not list once it is set.